**One key, several organization IDs, one read budget**

A reporting job might use one key and vary the organization ID from read to read, expecting a fresh 300 requests per minute for each. The Plugins API for Claude Enterprise charges all of those reads to the organization where the key was created, or to the parent organization if the key belongs to no organization of its own. This accounting rule covers any read that sends `organization_id`.